**Who can read MCP Inspector secrets when there is no keychain?**

Run the MCP Inspector over SSH or on a headless server with no D-Bus session, on Android/Termux, or on Linux without libsecret or an active Secret Service, and the keychain probe fails. Credentials then go automatically to a file that stays in plaintext until you provide an encryption key. Its `0600` permissions stop other non-root accounts. They don't stop root, they don't protect home directory backups or copies, and they don't restrict programs running under your account, among them the Inspector's own stdio servers. The file in question is `~/.mcp-inspector/secrets.json`.